Program notes for 600 films have to reach a festival's printer on Wednesday morning. The developer plans to have Claude draft them in the background and has two scheduling questions: when to submit, and how long the drafts will stay retrievable if the editor is slow.

Both answers come from the timing of the Message Batches API, which processes Messages API requests asynchronously at half price. Most batches complete within 1 hour, but the maximum is 24 hours, so a safe plan submits by Monday and leaves room for editing.

Results are available for 29 days after the batch was created. The clock starts at submission and not at completion, so a batch that runs for most of a day has already used part of that window. The developer copies the drafts into the festival's own database with `client.messages.batches.results()` in the TypeScript SDK once processing has ended.